`skill-creator`, a skill in the anthropics/claude-plugins-official repository for building and improving skills, gives Claude a task for the time when a skill's test prompts are running in the background. If no quantitative evals (measurable tests of the skill's results) exist yet, Claude drafts some. If some already exist, Claude can use them as they are or modify them where it feels something needs to change. In both cases Claude then explains the evals to the user.